Higher overall productivity and a feedback loop connecting community input to product development are two outcomes that Anthropic attributes to automating feedback analysis with Claude. With much of the process automated, employees had time for high-value tasks and could move quickly on insights. The company described in these claims, which come from an Anthropic Claude Enterprise case study, is Sourcegraph.